A usage row in Anthropic's Usage and Cost Analytics API carries several Claude API token counts, among them `uncached_input_tokens`, `cache_read_input_tokens` and `output_tokens`. Someone deriving per-token rates must know which of these counts from `GET /v1/organizations/analytics/usage` is the divisor for a given cost amount. The cost report can state it directly. Read `GET /v1/organizations/analytics/cost` with `group_by[]=token_type`, and every row is labeled with the name of the usage field it corresponds to. The dimension that supplies this label is `token_type`, and it is applied to the cost read.